**Worked example: reading the shares of one member-owned Plugin**

Suppose that a member of an organization, Dana, owns a Plugin and has given three shares of it over a week. On Monday she shared it with one member, a colleague named Luis. On Wednesday she gave a share to an RBAC Group. On Friday she shared it with every member of the organization. Those three grants cover all the audiences that a Plugin share can have in the Claude API: a single member, an RBAC Group, or the whole membership.

A developer who wants to see these grants calls the Claude API's List Plugin Shares endpoint, replacing `{plugin_id}` with the ID of Dana's Plugin:

```
GET /v1/organizations/plugins/{plugin_id}/shares
```

The endpoint orders its results from the most recently granted share to the oldest, so Dana's three shares appear in this sequence:

1. Friday's share, given to every member of the organization
2. Wednesday's share, given to the RBAC Group
3. Monday's share, given to Luis

A `PluginShare` object describes a single share, so this example involves three of them. To report who gave each one, the developer looks at the Plugin's `owner`, because that is the member who gave the share. Here the `owner` is Dana for all three.